To tidy his laptop, Daniel dragged his game project from the desktop into a new `code` folder. The next morning he ran his usual `claude --worktree physics` to give Claude Code an isolated working copy, and got an error saying the directory `belongs to a different repository`.

Claude Code creates a git worktree, a separate working directory on its own branch, by default under `.claude/worktrees/<name>/`. The error tells Daniel that git links the directory for the name he passed, `physics`, to some other location. A second error, `is a leftover worktree`, has the same meaning. Either can show up once a project has been copied or moved, as his was. Passing a different worktree name is the fix.